Following a teammate's setup notes, a developer at a seed distributor scrolls up and down a workspace's settings and can't find the option to click. It isn't on the page at all. The workspace is meant for an internal crop-order forecasting assistant on Claude Platform on AWS.

The missing option is the **Enterprise Frontier Safeguards** card, which turns on EFS (in beta) for a workspace from the Data retention page in the Claude Console. When the Claude Console hides this card, the step to take is to contact the company's Anthropic account team.

A card that is visible but marked **Ineligible** is a different case, and it comes with its own guidance. The tooltip on the badge gives the reason and tells the developer what to do. One known cause is an existing workspace on **Legacy ZDR** (Legacy Zero Data Retention), where the organization must create a new workspace for EFS.